If an endpoint rejects a Claude Code request for including `context_management`, a beta-only body field, recent versions recover by resending the request one time without it. Older versions made no second attempt, so the 400 error `context_management: Extra inputs are not permitted` reached the user directly. Updating is therefore the fix for a message that contains this text, and the version to reach is Claude Code v2.1.304 or later.